Devon, a marketing manager, offers to take the listing chores off his engineers' hands. He can read the team's plugin repository on GitHub but has never been allowed to commit to it, and he wonders how far he can get.

He can't get far without push access. The developer portal for Anthropic's directory, at claude.ai/directory/manage, asks GitHub whether the account he connected on claude.ai can push to the plugin's repository. It runs this check before it lets anyone:

* create a submission
* submit it
* publish the plugin
* relist it
* turn on auto-publish

If the portal can't confirm push access, the action stops and a message explains why. Devon needs a repository admin to give his GitHub account write access, and that account must be connected in the Claude organization he submits from.